The `type` field is the discriminator for entries in the `data` array returned by the Claude Compliance API's List project collaborators endpoint (`GET /v1/compliance/apps/projects/{project_id}/collaborators`). The array is a discriminated union, so the value of `type` decides which kind of principal, or grant recipient, an entry describes. It has four values:

- `"user"`: an individual user
- `"group"`: an RBAC (role-based access control) group
- `"organization"`: the whole organization
- `"organization_role"`: all holders of a specific organization-level role